**Listings that must match a database schema**

A used-boat marketplace turns sellers' rambling descriptions into rows with length, year, hull type and price. One malformed field breaks the import. The old trick of forcing a call to a named tool is out, since Claude Fable 5.2 answers forced tool use with a 400 `invalid_request_error`.

Structured outputs give two routes to schema-valid JSON. With strict tool use, the request keeps `tool_choice: {"type": "auto"}` and sets `strict: true`. The other route is JSON outputs.

One condition decides whether either route is open. If the organization uses customer-managed encryption keys, structured outputs aren't available for Claude Fable 5.2 or Claude Mythos 5.2, and that rules out strict tool use and JSON outputs alike. In such an organization, the marketplace omits `strict` and checks each tool input against the schema in its own code before writing the row.